**Q: Can Claude build a dashboard from our data warehouse? We're on Enterprise and I don't see anything for it.**

Yes, through the Data template for Claude artifacts. It works from a data warehouse or connected apps and produces dashboards, data stories, narrated short videos and letters. Every chart displays the query behind it and the time it was last refreshed.

You may not see it because of the default. On Team plans, Data is on by default, but on Enterprise plans the default switches to on only on November 20, 2026. Your admin doesn't have to wait for that date and can enable Data earlier under Templates in Organization settings > Artifacts.